# Bug report: status note placed ahead of a late result

**Component.** Translation agent that uses async tools on a message thread of the Claude Messages API.

**Background.** A slow translation job first gets a running result, which says that it is still in progress, and then a late result when it completes. A thread opens with a create request, and all later requests are continue requests. Both kinds of result are sent on a continue request like any other new message.

**Defect A.** The message builder writes the text "Job finished" and appends the late result after it. In another code path, the late result ends up in the request's second message.

**Expected.** A late result sits in the first message of the continue request, ahead of any text in that message. Elsewhere in `messages`, it can cause a 404 error or the `unexpected tool_use_id` error.

**Defect B.** The code tries to add the wait tool, which lets Claude wait for running calls, on the third request of the thread.

**Expected.** A continue request can't send `tools`, so the wait tool belongs on the create request. For threads that began without it, replay the conversation in a new create request that declares it. Because `tools` changes, some models need the `thinking` blocks left out of that replay.

**Defect C.** After a 404 error with the code `thread_not_found`, the result is discarded.

**Expected.** Replay the conversation from our own copy in a new create request that includes the result. A create request accepts every result that a request without `thread` accepts. The handler has to stay in place afterwards: the new thread can expire too, and on some threads each request with a later result returns the error again.